**If we shrink the max upload size in the Inference hooks settings, does every request to our server get smaller?**

Only file frames are affected. Lowering **Largest file size (MB)** keeps those upload-check requests under what your AI security server accepts, but it doesn't make prompt frames, which carry the conversation transcript, any smaller.

Before an Owner turns on **Send file content**, there are two options. Your server accepts request bodies up to 64 MiB, or an Owner lowers **Largest file size (MB)** until file frames fit. When picking the number, remember that a frame with content is about a third larger than the file. Check your actual body limit first, since many servers' defaults are far below 64 MiB. File checks are in beta, and Inference hooks are Claude Enterprise only.